**Q: A colleague said Altana reported a 2-10x speedup from Claude Code. Do I have that figure right, and who said it?**

The figure is right. It comes from Peter Swartz, Co-founder and Chief Science Officer of Altana, the AI-powered Product Network connecting the global supply chain. In Anthropic's August 20, 2025 announcement of Claude Code for business plans, he credited both products: "Claude Code and Claude have accelerated Altana's development velocity by 2-10x, transforming how we build sophisticated AI/ML systems that facilitate multi-party collaboration on large-scale knowledge graphs of global supply chains." Swartz also said: "We're taking on significantly more ambitious projects as a result." The 2-10x range is Swartz's claim about Altana's own development work.